**Annotated listing: each argument in the output-sync loop (Python SDK)**

The loop below waits until a self-hosted Claude Managed Agents server has copied the files that an agent wrote during a turn.

```python
client = Anthropic()
session_id = os.environ["SESSION_ID"]
betas = ["managed-agents-2026-04-01", "self-hosted-files-2026-12-09"]
event_types: list = ["user.tool_result", "session.files_synced"]

for _ in range(60):
    events = client.beta.sessions.events.list(
        session_id, types=event_types, order="desc", limit=1, betas=betas
    )
    if events.data and events.data[0].type == "session.files_synced":
        break
    time.sleep(5)
```

**`betas=betas`.** File events are in preview, may change, and require `self-hosted-files-2026-12-09` in the `anthropic-beta` header. The SDK takes that beta on every call instead of as a one-time client setting. SDK session calls supply the Managed Agents beta on their own; this listing names both.

**`event_types: list`.** The SDK defines no type for `session.files_synced`, so the filter is an ordinary list of strings.

**Two event types.** While copying is unfinished, the request returns the turn's last tool result. After the server finishes copying, it returns `session.files_synced` instead.

**`order="desc", limit=1`.** Together these ask for one event, taken in descending order, which the condition reads as `events.data[0]`.

**`events.data and ...`.** The first half keeps the loop from indexing into an empty result.

**`range(60)` with `time.sleep(5)`.** Sixty checks at 5-second intervals give a limit of 5 minutes. A `while True` loop would be a bug, because a turn that changed no outputs produces no `session.files_synced` event and the loop would never exit.